To learn which Claude API features are allowed for patient data, an engineer on a speech-therapy progress tracker writes a script. It calls each feature from the company's HIPAA-enabled organization and marks everything that succeeds as approved.

The script measures the wrong thing. A feature that is not HIPAA eligible remains outside HIPAA readiness even when the request succeeds. A `400` error is one possible outcome, but its absence proves nothing. The browser use tool shows this: it is not covered under HIPAA readiness, yet requests that include it are not blocked.

The approved list should come from the HIPAA column of Anthropic's feature eligibility table. Protected health information (PHI) must not be sent through any feature marked "No" there, whatever the script reported.